**What Invesco for Advisors connects advisors to**

Invesco for Advisors, a plugin in the Claude marketplace, is presented by Invesco as a way for advisors to connect with the firm for solutions and practice support. According to Invesco's listing, that help can serve three ends: simplifying complexity, strengthening client outcomes and growing what matters for the advisor's business. These benefits are Invesco's own claim, and the listing words them as things its solutions and support "can help" with.